# Exercise: predict the retry list after a Claude refusal

This Python SDK fragment plans retries for fallback credit, a Claude Platform beta (header `fallback-credit-2026-07-01`) that discounts a retry on another model when it carries the refusal's token. The helper `continuation` turns the partial response into an assistant message. After a 400 error, the application moves to the next entry in `attempts`.

```python
details = response.stop_details
if details and details.type == "refusal":
    token = details.fallback_credit_token
    attempts = []
    if token:
        if details.fallback_has_prefill_claim is not False:
            attempts.append(([*messages, continuation(response.content)], token))
        attempts.append((messages, token))
    types = {block.type for block in response.content}
    if types.isdisjoint({"server_tool_use", "mcp_tool_use"}):
        attempts.append((messages, None))
```

List the attempts for each response.

1. Token present, flag true, text blocks only.
2. Token present, flag missing, one `server_tool_use` block.
3. Token present, flag false, text blocks only.
4. No token, text blocks only.
5. No token, one `mcp_tool_use` block.
6. No `stop_details` at all.

## Answers

1. Three attempts, in the full order: the continuation with the token, the unchanged messages with the token, then the unchanged messages without it.
2. Two attempts, both with the token. A missing flag still permits the continuation, because some cloud platforms can omit it. The tokenless step is dropped because a server tool ran.
3. Two attempts: the original messages with the token, then without. An explicit `false` is the one value that removes the continuation.
4. One attempt, a plain resend to the fallback model.
5. None. Both token-bearing attempts need a token, and a plain resend would run the server tools again.
6. Nothing is planned. The `details and` guard stops the code before it reads `type`, `fallback_credit_token` or `fallback_has_prefill_claim`.